A Verification Portal refusal during user profile setup for Claude can mean that the account or project is already taken. Linking connects an AWS account (Amazon Bedrock) or a Google Cloud project (Claude Models on Google Cloud (Google managed)) to the organization that creates your user profiles, and the portal refuses one that is already linked to another organization. You can't unlink it yourself. To move the link, contact your Anthropic account team. The portal's limit on the number of links is a separate constraint.